**We're on a Team plan and I can't find Claude Slides anywhere. Is there a toggle in my personal settings that I missed?**

The switch to look for is at the organization level. On Team and Enterprise plans, an owner turns Claude Slides on under Organization settings > Artifacts. If Slides isn't offered anywhere for you, ask an owner of your organization to enable it there, or do it yourself if you are an owner.

A quick way to check afterward is to open Artifacts in the sidebar and see whether you can start a deck under Make something new.